Users of an in-house assistant complain that connected servers trigger model calls they never see. The developer who maintains this Model Context Protocol (MCP) client had wired those requests to be approved automatically, to save clicks.

These requests are MCP Sampling requests, in which a server asks for an LLM generation through the client. For trust, safety and security, there SHOULD always be a human in the loop who is able to deny them, so blanket auto-approval goes against the recommendation. Applications SHOULD do three things:

- Provide UI that makes reviewing sampling requests easy and intuitive.
- Let users view and edit prompts before they are sent.
- Present generated responses for review before delivery.

Sampling is deprecated as of protocol version `2026-07-28`, and existing implementations SHOULD migrate to direct LLM provider APIs. While this client still handles such requests, the review steps apply.